**Does RileyBot's creator think schools have already missed their chance with AI, the way they did with social media?**

No, Adam Webster, the architect of the Claude-powered K-12 assistant RileyBot, draws a contrast between the two. In Anthropic's case study he said that with social media "the horse was out of the gates by the time schools got to it, and there still isn't a safe version for students." AI is different in his view, because schools have an opportunity to be first and create a safe version. His reasoning is that students will use AI tools anyway, and RileyBot gives them a resource for responsible AI use.